**The `query` function in the Agent SDK**

`query` is a function that the Agent SDK, the library for embedding Claude Code in applications, exposes in both TypeScript and Python, together with the same primitives as the Claude Code CLI. You pass a prompt along with options. Those options include `allowedTools`, which controls what Claude can do, a system prompt and a permission mode. Claude streams messages back, and your code iterates over them and handles each in whatever way the app requires.